An engineering lead at a travel booking company is planning a sprint. Her team will let travelers browse the site together with a support representative, and she wants to split the work into tickets in a sensible order.

The Zoom plugin's get-started guide for the Zoom Cobrowse SDK, in Anthropic's knowledge-work-plugins repository, lays out four integration steps:

1. Get SDK credentials, meaning the SDK Key and SDK Secret.
2. Set up a token server that generates JWTs (JSON Web Tokens).
3. Integrate the customer SDK into the website.
4. Set up the agent view, which agents join through an iframe.

Later steps use what earlier ones produce. The token server signs JWTs with the SDK Secret, the customer page fetches a JWT from that server and starts a session, and the agent's URL carries the session's PIN.